The **Control subject** in Claude Tag is shown in the **Connect a gateway** dialog and is used by the console's connection check. It is a reserved test agent, the same in every organization, placed under the organization's own prefix:

```
wimse://identity.anthropic.com/org/<YOUR_ORG_ID>/agent/cagt_01YcVfxkQb6JRzqk5kF2tNLh
```

The example config of the Claude Tag gateway sample (anthropics/claude-tag-wif-gateway-sample) already carries this subject, but with a placeholder organization ID that has to be replaced with the real one.